Priya maintains a library-catalog assistant. Some searches are requested by Claude itself and others by scripts that Claude writes, and she has started building two separate reply paths, one for each.

One path is enough. With programmatic tool calling (PTC), the Claude API feature that lets Claude's code call tools from the code execution environment, results of both kinds are sent through the Claude API in the same shape. The Claude Cookbook's Python tutorial of November 24, 2025 (beta messages API, `advanced-tool-use-2025-11-20`) builds each one like this, where `tool_use_id` is the ID of the `tool_use` block being answered and `content` is the tool's output as a string:

```python
{"type": "tool_result", "tool_use_id": tool_use_id, "content": content}
```

What differs is the reader. The model sees only the results of calls whose `caller` type is `direct`. Results of `code_execution_20250825` calls are seen only by the code execution container, so Priya's long catalog listings stay out of the model's context window.